# Choosing Where to Work With Claude: A Decision Guide

Claude.ai is one way to reach Claude, and several specialized tools bring Claude to the places where work already happens. Start by asking where the task lives.

**The task is general.** For research, writing, analysis or file creation, use Claude.ai, which is available as web, desktop and mobile apps.

**The task is in a code repository.** Choose Claude Code, an agentic coding tool that understands a codebase, runs commands and carries whole development workflows from natural-language instructions. It works in the terminal, an IDE, the browser or Slack, and is strongest at software development, codebase navigation and git workflows.

**The task has many steps.** Claude Cowork is meant for complex jobs such as research briefs, document creation, file organization and data analysis. It runs on desktop. Web and mobile access comes with Pro and Max plans, and is in beta on Team plans and on Enterprise plans where an admin has enabled it.

**The task is in a Slack conversation.** Claude Tag puts Claude in a Slack workspace. Tag Claude in any thread for team collaboration, meeting prep or a quick answer in context.

**The task is a user interface idea.** Claude Design builds interactive UI prototypes.

**The task is in an Office file or an Outlook inbox.** Claude for Microsoft 365 appears as sidebars in Excel, PowerPoint, Word and Outlook, for editing in place and carrying context across documents.

**The task is on a web page.** Claude in Chrome is a browser extension that adds a sidebar to Google Chrome. It can observe what you are working on and act directly in the browser, which suits web research, email management and browser automation.